Family historians give a genealogy helper a surname and a village, and they expect it to locate relevant pages online and then read what those pages say. The developer wants the smallest Claude API configuration that covers both steps.

Two server-side tools do this: web search finds results, and web fetch retrieves a page's content. Each needs only a `type` and a `name` in the request:

```json
{
  "tools": [
    { "type": "web_search_20260318", "name": "web_search" },
    { "type": "web_fetch_20260318", "name": "web_fetch" }
  ]
}
```

On Claude 4.6 and later models, including Fable and Mythos, these versions also bring dynamic filtering: Claude writes and runs code that filters search results before they reach the context window. It activates automatically, so the genealogy helper sends no beta header and does not declare the `code_execution` tool for it.